On his first day at a clinic group, a data analyst is told to get Anthropic's healthcare tools working in Claude before an afternoon meeting. He has the repository name and nothing else.

Installing the Claude for Healthcare plugin takes two commands, run in this order:

```bash
/plugin marketplace add anthropics/healthcare
/plugin install healthcare@healthcare
```

The first command adds the GitHub repository anthropics/healthcare as a plugin marketplace. The second installs the plugin, which is identified as `healthcare@healthcare`. These two lines are the whole Quick Start in the repository's README. Because Claude for Healthcare is one plugin, the analyst does not need further install commands for its individual skills or its connected MCP servers.